On his first day with a Zoom app project, a junior engineer has a list of features to call, such as reading meeting details and sharing the app, but he is unsure which line of code belongs at the top.

In the Zoom Apps SDK (`@zoom/appssdk`), `zoomSdk.config(options)` must be called first. It initializes the SDK and declares the app's capabilities, given as a list of API names. The API reference in the Zoom plugin for Claude shows the call this way:

```javascript
const configResponse = await zoomSdk.config({
  capabilities: ['getMeetingContext', 'shareApp', ...],
  version: '0.16'
});
// Returns: { runningContext, clientVersion, unsupportedApis }
```

The `...` stands for further capability names. He lists the ones his app needs, passes the `version`, and awaits the result, an object with three fields: `runningContext`, `clientVersion` and `unsupportedApis`. His other SDK calls come after this one.